**If a customer saves an answer under `review-responses/` in their EFS bucket, can Anthropic edit it afterward?**

Not through the review role. In the CloudFormation template for an Enterprise Frontier Safeguards (EFS) customer-held Amazon S3 bucket, `anthropic-efs-${RoleDigest}-review` can read and list the customer's responses, but it cannot write, change or delete them. Apart from its separate removal session, the role's access by prefix is:

| Prefix | What Anthropic does |
|---|---|
| `review-cases/` | Writes, reads and lists review cases |
| `review-summaries/` | Writes summaries |
| `review-notices/` | Writes notices |
| `review-responses/` | Reads and lists responses |

A session with source identity `anthropic-efs-review-removal` can list and permanently delete cases, summaries and notices, but not responses. The review role also cannot read a transcript.